**The customer is still Linked, but I need them to go through approval again. Must I unlink first?**

That hinges on whether the active connection has a refresh token. In Claude Platform OAuth Linked billing (beta), a connection has one if the customer approved the `offline_access` scope.

- **It has a refresh token:** unlink the customer, then have them approve again. This applies even if you lost the token; what counts is that the connection has one, not that you still hold it.
- **It has none:** leave the connection in place and send them to approve again with the same `scope`, unless an access token leaked, in which case unlink first.

Look at whether `offline_access` was approved before choosing a path.